**How to reorder and present a Claude Slides deck without a mouse**

These steps apply to a deck made with Claude Slides, the presentation template for Claude artifacts. On Windows, read Return as Enter.

1. Press F6 until focus reaches the list of slide thumbnails. Screen reader users should get their overview of the deck here, because the "Canvas" view, which shows every slide at once, gives a screen reader nothing to read.
2. Browse with the Left and Right arrows, which show each slide in the editor as you pass it. Home and End go to the first and last slide, and Return moves onto the current one.
3. Open a slide's menu with Shift+F10, or with the Menu key that some Windows keyboards have. It includes "Duplicate slide," "Add slide after," "Move left," "Move right," "Skip slide," and "Delete slide."
4. Choose "Move left" or "Move right" to change the order. These commands are the keyboard route to reordering.
5. Be careful with Delete and Backspace on a thumbnail, since either removes that slide right away. Cmd+Z (Ctrl+Z on Windows) restores it, and a deck always keeps at least one slide.
6. Tab to "Present" in the toolbar, press Return to open its menu, and press Return on "Present."
7. Advance with the Right arrow, Down arrow, Page Down, or Space. Go back with the Left arrow, Up arrow, or Page Up. Home and End jump to the first and last slide, 1 to 9 jumps to that slide if the deck has that many, and F turns full screen on or off.
8. Press Escape to end, which puts focus back on "Present."